Customer comments are the raw material of Rafael's job as a user researcher. His company's support conversations live in Intercom and his interview notes in Dovetail, and he wants to know how the design plugin from Anthropic's knowledge-work-plugins repository treats each.

Both sit in the user feedback connector category. Plugin files refer to it as `~~user feedback`, a placeholder for whatever feedback tool the user connects. Intercom is the MCP server the plugin includes for this category, an MCP server being the connector to an outside tool. Productboard, Canny, UserVoice and Dovetail are listed as other options. For Rafael, Intercom is the pre-configured one. Dovetail is not included, but since any MCP server in the category works, connecting one for Dovetail makes it a tool that `~~user feedback` can mean.